The backend of a marina's berth-booking system is written in a stack where the team prefers bare HTTP requests. They want an agent to check the waiting list each morning without running their own timer.

A Claude Managed Agents scheduled deployment (beta) creates a session on every cron firing, and one `POST` to `https://api.anthropic.com/v1/deployments` sets it up:

```bash
curl -fsSL https://api.anthropic.com/v1/deployments \
  -H "x-api-key: $ANTHROPIC_API_KEY" \
  -H "anthropic-version: 2026-10-21" \
  -H "anthropic-beta: managed-agents-2026-04-01" \
  -H "content-type: application/json" \
  -d @- <<EOF
{
  "name": "Waiting list check",
  "agent": "$AGENT_ID",
  "environment_id": "$ENVIRONMENT_ID",
  "async_tools": {"type": "enabled"},
  "initial_events": [
    {"type": "user.message", "content": [{"type": "text", "text": "Check the berth waiting list."}]}
  ],
  "schedule": {
    "type": "cron",
    "expression": "0 7 * * *",
    "timezone": "America/New_York"
  }
}
EOF
```

The request carries four headers, and the `anthropic-beta` one is required and must be written by hand without the SDK. `agent` and `environment_id` are required, and `initial_events` needs at least one `user.message` or `user.define_outcome`.